# Questions and answers: which enterprise options reach the Claude Science desktop app?

An option that an organization uses with another Anthropic product doesn't necessarily apply to the Claude Science desktop app. These answers are about that standalone app. Access to it ended on December 16, 2026 (January 8, 2027 for Enterprise), and Claude Science is now in Claude.

**Can inference for Claude Science requests be kept in the United States?**
Yes, on usage-based Enterprise plans. With US-only inference, the model processes Claude Science requests in the United States, just as it does for the organization's other Claude apps.

**Can inference run on a third-party cloud platform or in our own cloud tenancy?**
No. Neither route is available for the desktop app.

**Does a Claude Code zero-data-retention arrangement include Claude Science sessions?**
It doesn't. That arrangement covers Claude Code sessions, and zero data retention isn't offered for the Claude Science desktop app at all.

**Is the app covered by Anthropic's Business Associate Agreement?**
The agreement's coverage doesn't include the app. Keep protected health information out of Claude Science.

**Are Enterprise Frontier Safeguards supported?**
They aren't available for the desktop app.

**Which of these options works, in short?**
US-only inference is the one option on this page that applies, and only on usage-based Enterprise plans. The other four (zero data retention, Business Associate Agreement coverage, Enterprise Frontier Safeguards, and inference through a third-party cloud platform or your own tenancy) are unavailable.